**Q: Columns in the closing-checklist "what's blocking" tables? And where's the critical path shown?**

In the Mode 4 status report of the closing-checklist skill (corporate-legal plugin, Anthropic's claude-for-legal repository), both tables of blocking items use five columns: ID, Item, Due, Status and Days to due. The "Blocking and at risk" section and the "Blocking, on track" section share this layout:

```markdown
| ID | Item | Due | Status | Days to due |
|---|---|---|---|---|
| [CP-XXX] | [item] | [date] | [status] | **[N]** |
```

The critical path comes last. The report ends with a line labeled "Critical path" that names the item or items that would push the deal's close date if they slip.